# How to prepare Claude Code for Windows, Perforce, and legacy-encoded files

A codebase kept in Perforce, edited on Windows, and holding older text files touches three Claude Code behaviors. Two are controlled by environment variables:

```
CLAUDE_CODE_PERFORCE_MODE=1
CLAUDE_CODE_DISABLE_IN_PROCESS_SHELL_READS=1
```

1. **Protect read-only files.** Set `CLAUDE_CODE_PERFORCE_MODE` to `1` so that the Edit, Write, and NotebookEdit tools don't overwrite read-only files in the Perforce workspace. With it set, each of the three tools declines the change and directs Claude to run `p4 edit` first.

2. **Decide where read-only shell commands run.** On Windows, Claude Code can execute some read-only Bash commands itself, without launching the programs they name. `cat notes.txt | grep TODO` is one example. Set `CLAUDE_CODE_DISABLE_IN_PROCESS_SHELL_READS` to `1` if security or audit tools need those commands to run in Git Bash.

3. **Know which files the editing tools refuse.** Edit, Write, and NotebookEdit reject any file that is neither valid UTF-8 nor marked with a little-endian UTF-16 byte-order mark. Non-ASCII text stored as Shift-JIS or Windows-1252 is refused, as are binary files and UTF-8 files with an invalid byte sequence.

4. **Choose how such files get changed.** After a refusal, the error message points Claude to a shell command that keeps the encoding intact, or to asking you whether the file should be converted to UTF-8 first. If the encoding matters to you, watch for a third route: Claude can delete the file and create it again with Write. The replacement is UTF-8, so the original encoding does not survive.